Halving a pair of coordinates turns Claude's (600, 400) into a click at (300, 200), and on some Macs that is the correct position. The screenshot Claude saw was captured at double the logical resolution, while Claude's numbers refer to the image's pixels. Shrinking every capture by 2x before it is sent removes the mismatch just as well. Either fix is what a Claude API computer use integration applies on macOS Retina displays, whose device pixel ratio is 2.